Legal advice at a law school clinic should follow analysis and the supervising professor's review, and an intake interview happens before either of those. For that reason, giving advice during intake is on the list of things that the client-intake skill does not do. The skill, which belongs to the legal-clinic plugin in Anthropic's claude-for-legal repository, puts it this way: "Intake is gathering; advice comes after analysis and professor review."